For an artifact created outside a chat, `claude_artifact_published` in the Compliance API activity feed (GET `/v1/compliance/activities`) is recorded when the artifact is saved. That includes saves of private artifacts and, for some artifacts, edits to stored content that produce no new version. Not every save gets its own entry: those versionless edits, along with automatic saves made while a person keeps editing, may be recorded periodically for that person rather than once per save.